Before resending a request to refresh its cache entry on Claude Fable 5.1, ask three questions. Does it stream? Does it use structured outputs? Is it part of Message Batches? Each of those is rejected alongside `max_tokens: 0`, the setting behind the prompt cache keep-alive. A working request on this model cannot contain forced `tool_choice` or `thinking.type: "enabled"`, since both already produce a 400 error, so they are off the checklist. The same three questions cover Claude Fable 5.2, Claude Mythos 5.2 and Claude Mythos 5.1.